# Questions and answers: memory stores in the Managed Agents quickstarts

**Which quickstarts show memory stores?**
In Anthropic's claude-quickstarts repository, `knowledge-wiki/`, `daily-brief/` and the `docker-memory/` variant of `self-hosted-sandboxes/` all give Claude Managed Agents sessions a memory store to work with.

**How does `knowledge-wiki/` use one?**
Its knowledge wiki is a versioned memory store. One dynamic workflow run, made up of extractors, a resolver, analyzers and an organizer, distills a document corpus into the wiki once. Repeated analyst questions are then answered from the wiki instead of by re-reading documents, at a lower per-question cost, and every fact carries `[source | as-of]` provenance.

**What data does it work on?**
The worked example is a real M&A data room, the 2024 Squarespace / Permira take-private, fetched from public SEC EDGAR filings.

**Where do memory stores fit in `daily-brief/`?**
Two of its six resources are memory stores. The others are an agent, an environment, a vault and a cron deployment. Each resource is a file applied with `ant apply`, and setup takes one script plus two vault credentials. With no host process, the app posts one short brief to Slack each weekday morning, based on your Slack channels and GitHub pull requests.

**Can a session on my own hardware mount a memory store?**
Yes. In `self-hosted-sandboxes/`, the environment is a work queue that a host process polls with the environment key, launching one short-lived Docker container per claimed session. The `docker/` variant is the all-CLI baseline. The `docker-memory/` variant runs the Python SDK worker inside the container, so each session mounts a memory store at `/mnt/memory` and syncs it back. It uses a per-session token so that the environment key stays out of the containers.